**Why did I still get a refusal during a traffic spike?**

*We've run on the Claude Messages API for a while and recently set `fallbacks`. It worked fine until a busy afternoon, when refusals started reaching users again. Doesn't the retry ride on the first model's quota?*

It doesn't, and that is one possible cause of what you saw. Under server-side fallback (beta), which reruns a refused request on a second model inside the same call, every attempt draws on the rate limits of the model that runs it. The retry therefore needs capacity on the fallback model. When that model has no room left, the response you receive is the refusal. Estimate how many refusals you expect, and size the fallback model's rate limits to absorb that volume.